A return to the old CA is a special case in the certificate check that follows a Claude Enterprise MCP tunnel token leak. The engineer's list holds the certificate authorities (CAs) that should be on the tunnel. If the team went back to the old CA while a proxy, including one on an added host, might still serve a certificate from the new one, the list also gets the new CA's fingerprint.